**Q: New to this! Some of my MCP tools need to ask the user something halfway through, and one should show a chart. What are my options?**

Anthropic's `build-mcp-server` skill, part of the mcp-server-dev plugin, sorts this into three cases for Model Context Protocol (MCP) tools. Simple structured input, like picking from a list, entering a value or confirming, calls for elicitation, which is spec-native and needs zero UI code. Host support is rolling out (Claude Code ≥2.1.76), so pair it with a capability check and a fallback.

Rich or visual UI, meaning charts, custom pickers with search or live dashboards, calls for MCP app widgets. These are iframe-based and need `@modelcontextprotocol/ext-apps`, so your chart belongs here. A tool needing neither can stay a plain tool returning text or JSON.